**Q: Experienced TypeScript dev here. Is the UI state layer in the Claude Agent SDK email agent demo just untyped JSON blobs, or do I keep my types?**

You keep them. The UI State and Components Specification for the email agent in anthropics/claude-agent-sdk-demos calls for full TypeScript support throughout the UI state and component system, with generics for state typing. A state template carries its data type, as in `UIStateTemplate<MeetingCalendarState>`, and the type parameter also appears on reads, writes and component props:

```typescript
get<T>(stateId: string): Promise<T | null>;
set<T>(stateId: string, data: T): Promise<void>;

interface ComponentProps<T = unknown> {
  state: T;
  onAction: (actionId: string, params: Record<string, unknown>) => void;
}
```

Note that `get` can resolve to `null`, and that `T` defaults to `unknown` in `ComponentProps`.